**I just came across the Indeed integration for Claude. I'm guessing it only shows job titles, and I'd have to dig up the full posting myself. Is that right?**

No, it goes further than titles. The Indeed integration, listed in the Claude marketplace on claude.com, is described as doing three things. It lets Claude search for and retrieve job listings. It gives Claude access to detailed job descriptions and requirements. It also lets Claude provide direct job links to the user. According to that listing, a person using Claude with the Indeed integration can therefore get the description, the requirements and a link to the job, in addition to the search results themselves.